**Matchers in Claude Code hooks: a syntax reference**

A Claude Code hook is a command that runs automatically on an event, and a matcher is the string that filters which tools trigger it. For tool filtering, matchers apply only to PreToolUse (before a tool executes), PostToolUse (after a tool completes) and PermissionRequest (before a permission dialog appears).

| Matcher | What it matches |
|---|---|
| `"Write"` | Only the Write tool |
| `"Write\|Edit"` (names joined by a pipe) | Either the Write or the Edit tool |
| `"*"` or an empty string | All tools |
| `"Bash(npm test*)"` | Bash commands starting with `npm test` |
| `"mcp__memory__.*"` | The pattern format for Model Context Protocol (MCP) tools |

Case matters: `"bash"` will not match the Bash tool.

The matcher sits beside the list of hooks it controls:

```json
{
  "hooks": {
    "PreToolUse": [
      {
        "matcher": "Write",
        "hooks": [
          {
            "type": "command",
            "command": "your-command-here"
          }
        ]
      }
    ]
  }
}
```

Once a hook is triggered, its script receives JSON on stdin with session information and event-specific data. The common fields include `session_id`, `transcript_path`, `cwd`, `permission_mode` and `hook_event_name`. Tool-related hooks get two more, `tool_name` and `tool_input`, which let a script base its response on the actual tool call.

Several hooks can match one event. In that case Claude Code runs them in parallel, and it deduplicates identical commands automatically. Each hook has a default timeout of 60 seconds, and the timeout is configurable per hook.